Fantasy-football recaps on a hobby site are written by Claude from a TypeScript backend. Its owner debugs with `console.log` lines placed before and after each call, and he keeps forgetting them in new code paths. The project has no tracing packages.

The Anthropic TypeScript SDK can emit an OpenTelemetry span for each request it sends, which replaces the manual logging. He upgrades the SDK first. Because the application doesn't use the OpenTelemetry SDK yet, he also installs four npm packages: `@opentelemetry/api`, `@opentelemetry/sdk-trace`, `@opentelemetry/context-async-hooks` and `@opentelemetry/core`.

```bash
npm install @anthropic-ai/sdk@latest
npm install @opentelemetry/api @opentelemetry/sdk-trace @opentelemetry/context-async-hooks @opentelemetry/core
```

The second command installs the OpenTelemetry SDK with a console exporter for printing spans. Next he registers a tracer provider, the object that creates spans, before the first call to trace. The Anthropic SDK uses it, so his SDK calls stay as written.